**Q: I'm on the Claude Science tab in Analytics looking for what we spent. Am I in the wrong place?**

For spend, yes. The Claude Science tab in Analytics is for adoption and session metrics. To see Claude Science spend, go to the Overview tab of Analytics and select Claude Science in the product filter. The same filter on the Overview tab is what you use to compare active members across products.

Some use of the Claude Science plugin in Claude is counted as Chat or Cowork spend instead: plugin use before December 18, 2026, and plugin use in organizations with restrictions such as HIPAA or customer-managed encryption keys. Replies that don't use the plugin also count as Chat or Cowork spend.